A legal operations coordinator spends much of her day in Claude and wonders whether she can reach the Epiq platform her department uses from there, signed in as herself. She searches the Claude marketplace on claude.com and finds a plugin named Epiq Access. A plugin is an add-on that connects Claude to an outside service, and this one connects to the platform of the same name. Its listing describes it in one line: "Secure, identity-aware access to the Epiq Access platform." Identity-aware means that the connection takes account of who the user is; the listing says that the same Epiq Access permissions and controls apply through the plugin. To set it up, she uses the "Add to Claude" link on the plugin's marketplace page, which opens in a new tab.